A file that shows up at `/mnt/session/uploads/data.csv` in a Claude Managed Agents (beta) sandbox was mounted with the shorter path `/data.csv`. Whatever location a developer specifies is placed beneath `/mnt/session/uploads/`, the session's uploads directory, so looking for the file at the sandbox's `/data.csv` means looking in the wrong place. The field holding the shorter value is `mount_path`, shown here in the Python SDK with an existing agent, environment and uploaded file:

```python
session = client.beta.sessions.create(
    agent=agent.id,
    environment_id=environment.id,
    resources=[
        {"type": "file", "file_id": file.id, "mount_path": "/data.csv"},
    ],
)
```